# Timeline of a Dockerized Zoom transcription bot

This is the order of events in the Linux transcription bot that the Zoom plugin's guide describes. The plugin is partner-built/zoom-plugin in the GitHub repository anthropics/knowledge-work-plugins.

**At image build.** The Dockerfile places `zoom_meeting_sdk/` in `/app/lib/`. The `transcription_bot` binary and the script `setup-pulseaudio.sh` go to `/app/`, and `chmod +x` makes the script executable.

**At container start.** The CMD lists the audio script first and the bot second:

```dockerfile
CMD ["/app/setup-pulseaudio.sh && /app/transcription_bot"]
```

**During audio setup.** The script prepares PulseAudio for headless operation. It launches the daemon, then creates a virtual speaker followed by a virtual microphone:

```bash
pulseaudio --start --exit-idle-time=-1
pactl load-module module-null-sink sink_name=virtual_speaker
pactl load-module module-null-sink sink_name=virtual_mic
```

**While joining.** The production pattern `joinMeetingWithRetry(int max_attempts = 5, int retry_interval_ms = 60000)` tries up to five times by default, with a 60-second sleep between tries and none after the last. An attempt succeeds only if `meeting_service->Join(join_param)` returns `SDKERR_SUCCESS` and `waitForJoinCallback()` returns true as well. If no attempt succeeds, the function returns false.

**During the meeting.** Results come back from AssemblyAI over a WebSocket. The example client parses each message as JSON and acts only on those whose `message_type` is `"FinalTranscript"`; for these it prints `text` and `confidence` and stores the text with a timestamp in a database. As an optional debugging aid, every mixed-audio buffer is also written to `meeting_audio.pcm`, a `std::ofstream` opened with `std::ios::binary`.

**At teardown.** The destructor of the audio-handling class, `TranscriptionAudioDelegate`, closes that debug file.